**New to server-side tools on the Claude API. What do I put in `tools` for code execution? Can I call it `python_sandbox`?**

The definition has two fields and takes no extra parameters:

```json
{
  "type": "code_execution_20250825",
  "name": "code_execution"
}
```

You can't rename it, because `name` has to be `code_execution`. The `type` field picks the version of the tool. The version above, `code_execution_20250825`, supports Bash commands and file operations. The other current versions are `code_execution_20260120` and `code_execution_20260521`, and every model that supports the tool, such as `claude-opus-5-6`, accepts all three types. Whichever version you select, the name stays the same.